**How to start using the Fingerprint connector with Claude**

The Fingerprint MCP Server is the connector, listed in the Claude marketplace, that gives Claude a direct link to Fingerprint's device intelligence platform for fraud prevention. With it, you can query identification events and manage your Fingerprint workspace in order to detect bots, account takeovers and suspicious activity.

1. **Get a Fingerprint account.** If you are new to Fingerprint, you can sign up for free at fingerprint.com.

2. **Add the connector.** Fingerprint's marketplace listing has an "Add to Claude" link.

3. **Connect your account.** Getting started requires connecting to your Fingerprint account, and the workspace that Claude queries is your own.

4. **Ask a question in plain language.** The listing suggests four prompts to try:
   - "Show me bot traffic from the last hour."
   - "Is this signup spike part of a coordinated operation?"
   - "Who are my most suspicious visitors and why?"
   - "Help me implement Fingerprint to protect my site."

5. **Read the answer in the conversation.** Fingerprint's listing states that Claude queries your workspace and returns insights in seconds. It also says that this conversational way of querying requires neither dashboards nor manual correlation.

The first three suggested prompts ask about traffic and visitors: recent bot activity, a sudden rise in signups, and a ranking of suspicious visitors with reasons. The fourth is a different kind of request, because it asks for help putting Fingerprint in place on a site.